A mobile developer sees `Resource temporarily unavailable` in the test output of a Claude Code cloud session, and a teammate's unrelated build fails the same way minutes later. Both sessions run on the company's own runners in a self-hosted environment, which is in public beta on Team and Enterprise plans.

That text is the standard message for `EAGAIN`, the error a refused call returns when sessions hit a shared process and thread limit. At the limit the kernel refuses to create new processes and threads. Commands, builds and tests can then fail in any session sharing the limit, which would explain why two separate tasks broke together.

The operator should check whether that limit was reached. To resize it, measure what one session needs, multiply by the number of sessions sharing the limit, and leave room for larger builds.